**Do I need an Opus model for the text editor tool, or can I use Sonnet, Haiku or an older release?**

Opus isn't required. The Claude API's text editor tool (`str_replace_based_edit_tool`), which lets Claude view and edit files, is supported across five model families:

- The supported Fable models are `claude-fable-5-2`, `claude-fable-5-1` and `claude-fable-5`.
- Mythos support covers `claude-mythos-5-2`, `claude-mythos-5-1`, `claude-mythos-5` and `claude-mythos-preview`.
- For Opus, you can use `claude-opus-5-6`, `claude-opus-5-5`, `claude-opus-5`, `claude-opus-4-8`, `claude-opus-4-7`, `claude-opus-4-6` or `claude-opus-4-5-20251101`.
- Sonnet options are `claude-sonnet-5-6`, `claude-sonnet-5-5`, `claude-sonnet-5` and `claude-sonnet-4-6`.
- Haiku works as `claude-haiku-5-5` or `claude-haiku-4-5-20251001`.

Pass one of these IDs as `model` in your Messages API request and include the tool in `tools`.